**Q: I'm new to administering Claude Code. What do I do with `settings-hipaa.json`, and what does it change once it's in place?**

Deploy it under the name `managed-settings.json`. The file is part of the HIPAA settings example in the anthropics/claude-code repository, and the example's README names two effects. First, commands that run inside Claude Code's sandbox can reach only the hosts that your organization lists. Second, the retention period for local session data is 30 days as shipped.

That 30-day figure is meant to be edited. One of the steps before deployment is to set the `cleanupPeriodDays` key to your organization's own retention period. The host list lives in `sandbox.network.allowedDomains`, which ships with placeholder hosts that you replace.